**Why a resolved finding stays open in Claude Approvals**

Someone resolves a finding's review thread, yet Claude Approvals still treats it as open. One possible reason is that the person is missing from a list: their resolve alone works only if all lists applying to the finding's file name them. The other thing to check is the placement of the list. It must be on a rule without an `if` key, that rule must cover the file, and it must live in the policy file that decides for the file. The list itself is set with the rule's `findings` key in `.claude/approvals.yml`.